A single question for `claude-opus-5-6` fits in a JSON body of three fields when it is sent to the Claude Messages API the way the Claude Platform quickstart sends it. The question itself is a `content` string, paired with `"role": "user"` in an object, and that object sits in an array.

```json
{
  "model": "claude-opus-5-6",
  "max_tokens": 1000,
  "messages": [{"role": "user", "content": "How do tides form?"}]
}
```

The array is called `messages`, the number `1000` belongs to `max_tokens`, and the model name goes in `model`.